Predefined agents, in the beta Managed Agents multiagent configuration of the Claude API, are saved agents. A session object lists them in `predefined_agents`, where each entry is a full `agent` definition of type `BetaManagedAgentsSessionThreadAgent` with `id`, `name`, `description`, `execution_identity`, `mcp_servers`, `model`, `skills`, `system`, `tools` and `version`. They differ from inline agents, which are not saved: an inline agent is defined at the moment the agent spawns a session thread, or inside the plan of a workflow run.